# Worked example: self-built sandbox images on EKS

A team wants Claude Managed Agents self-hosted sandboxes on an EKS cluster, using images it compiled itself. The upstream Agent Sandbox controller is installed, and a node group has gVisor's `runsc` registered as a containerd handler.

The team checks out `anthropics/anthropic-cli` at the tag `sandboxes-v<version>` and builds both images under the release's version:

```sh
TAG=<version>
docker buildx build -f sandboxes/dispatcher/Dockerfile -t "REGISTRY/cma-dispatcher:$TAG" --push sandboxes
docker buildx build -t "REGISTRY/cma-sandbox:$TAG" --push sandboxes/image
```

Next comes the settings file for the `cma-sandboxes` Helm chart:

```yaml
platform: eks
image:
  registry: REGISTRY
egress:
  clusterCIDRs:
    - 203.0.113.10/32        # the cluster's API endpoint
  cmaServer:
    public: true
```

The three required choices are present: `platform` (`eks` here, with `gke` and `generic` as the other values), `egress.cmaServer`, and `egress.clusterCIDRs`, which keeps sandboxes off the API endpoint and off any of the team's ranges outside the private ranges. `egress.clusterIsPrivate: true` is the alternative to that list.

`image.registry` is set because the images are self-built. `image.tag` is omitted because the tag equals the release's version. The settings `image.dispatcherDigest` and `image.sandboxDigest`, which pin the two digests in the release's notes, are left out, so the cluster pulls by tag.

No `runtimeClass` block is needed. Sandbox pods run under `gvisor` by default, and on `eks` the chart creates that RuntimeClass for the `runsc` node group unless `runtimeClass.create` is `false`.

After installing, the team checks the result from a workstation, with the three environment variables set:

```sh
cma-dispatcher preflight -namespace cma -skip-network-probe
```

That form serves `eks` and `generic`. GKE adds `-claim-mode direct -api-version auto`. The skip flag stays until the network probe exists.